**Q: Does it matter where a Cowork scheduled task was created? I believed tasks made in the unified Claude experience were invisible to the Compliance API's session endpoints.**

They're visible. The remote session list, the Compliance API listing that covers sessions running in the cloud, returns cloud runs of Cowork scheduled tasks, and that includes tasks users create in the unified Claude experience. Access requires a Claude Enterprise organization and a Compliance Access Key with the `read:compliance_user_data` scope.

The deletion rule applies to these tasks as well. Once a user deletes one, the sessions started by its runs are deleted too, and the Compliance API cannot recover them. That can happen at any time, so export the transcripts you must keep on a regular schedule.